**`claude_platform`, `claude_enterprise`, and `claude_team`**

`claude_platform` marks a Claude Console organization in the `organization_type` field of the Claude Compliance API's List organizations response. `claude_enterprise` marks a claude.ai organization on the Enterprise plan, and `claude_team` one on the Team plan. Organizations of any other kind, such as a claude.ai organization on a different plan, carry `null`. The set of values is open: Anthropic can add to it, so an unrecognized value should be treated as `null` would be.